401 Unauthorized from the Claude API, with error type `authentication_error`, has two standard fixes. The first is to set the `ANTHROPIC_API_KEY` environment variable. The second is to log in with the `ant` CLI and leave the Anthropic SDK client constructor empty:

```
ant auth login
```

A 401 is not retryable, so the credential setup is what has to change.